A developer at a bicycle courier company wants to build a dispatch-note summarizer. He is an Admin of the company's Claude Console organization but only an ordinary member of its Claude Team plan, and he can't work out how to get the plan to fund API requests.

Team plans include pooled monthly Claude API credits, and claiming them takes two roles held by the same person: Primary Owner or Owner on the Team plan, and Admin or Billing in the Console organization. The developer has only the second.

An Owner who also holds Admin or Billing in that organization opens **Organization settings > Billing** on claude.ai. In the **API credits** section, she selects the Console organization, which accepts the program terms by linking. She can't change that link herself afterward, so it should be the organization where the summarizer will run.